A research engineer manages all his Python projects with a tool that keeps a lockfile, and he does not want to build a virtual environment by hand for one benchmark. He asks how the install changes for him.

The τ-bench setup guide for Anthropic's Picking the Right Model workshop supports `uv` for tau2-bench, Sierra's benchmark for agentic tool use. After cloning, he runs `uv sync` in place of the venv and `pip install -e .` steps, and then stays in `uv` for everything downstream:

```bash
uv sync
uv add <package>
uv run tau2 ...
uv run python -c "import X"
```

Dependencies go in with `uv add <package>`, which persists in the lockfile and survives `uv sync`, rather than bare `pip install`. Execution uses `uv run tau2 ...` or `uv run python ...`. The last command verifies that a dependency is reachable from the entrypoint he will actually use.